Reviewing a teammate's new morning summary agent, Samir notices that it calls Slack from a shell. He asks whether the agent could simply print the bot's secret token.

In the Daily brief quickstart from anthropics/claude-quickstarts, Slack is indeed called from the sandbox shell with `curl`, but the bot token is a vault credential. The vault is the Claude Managed Agents container that holds the quickstart's Slack and GitHub credentials. What the agent sees in `$SLACK_BOT_TOKEN` is a placeholder. The real token is substituted at egress, as the request leaves, and only on requests to `slack.com`. Reading the variable inside the sandbox therefore shows the placeholder.

GitHub takes a different route. The agent reaches it through GitHub's MCP server, using the read-only token from the same vault.